**Q: My teammate says that once a Claude Code plugin skill passes validation, the creation process is over. Is that how Anthropic describes it?**

No. In the skill-development skill from Anthropic's plugin-dev plugin, validation is Step 5, and Step 6 is "Iterate". The guide notes that users may request improvements after testing, often right after using the skill, when they have fresh context of how it performed. The iteration workflow has four steps:

1. Use the skill on real tasks.
2. Notice struggles or inefficiencies.
3. Identify how SKILL.md (the skill's main instruction file) or bundled resources should be updated.
4. Implement changes and test again.

Bundled resources are the optional files packaged with a skill, such as scripts and references.